**PagerDuty connect form fields in Claude Tag**

The connect form for the Claude Tag PagerDuty connector has two fields to fill in:

| Field | Value |
| :- | :- |
| Claude's API key | The API key from PagerDuty |
| Allowed websites | `api.pagerduty.com` (preset) |

**Claude's API key** takes the credential generated in PagerDuty, normally a general-access read-only key. **Allowed websites** arrives already filled in, although accounts on PagerDuty's EU service region use `api.eu.pagerduty.com` instead.